Vague or subjective claims are one category in the taxonomy of the marketing-claims-review skill, which Anthropic publishes in the product-legal plugin of its claude-for-legal repository. The skill defines them as subjective assertions with no measurable content and gives three examples: "The best way to manage your projects", "You'll love it" and "Revolutionary". It does not declare them safe. Whether they are actionable depends on jurisdiction, context and audience, and the skill says to research before concluding.